`/ip-legal:portfolio` is the command that runs the portfolio skill in the ip-legal plugin of Anthropic's claude-for-legal repository. Its argument hint lists four options:

```
[--report [--days N] | --add | --update | --audit]
```

The skill reads its register, the YAML file that lists the tracked IP assets, from `~/.claude/plugins/config/claude-for-legal/ip-legal/portfolio.yaml`. For example, an audit of that register is started like this:

```
/ip-legal:portfolio --audit
```